**Troubleshooting: No Text Printed After `RunToCompletion` in the Anthropic Go SDK**

**Symptom.** A program uses the beta tool runner (`BetaToolRunner`) in the Anthropic Go SDK. `runner.RunToCompletion(context.Background())` returns without an error, but the code that reads the reply is written for the wrong type and does not get at Claude's answer:

```go
for _, block := range message.Content {
    switch block := block.AsAny().(type) {
    case anthropic.TextBlock: // wrong namespace
        fmt.Println(block.Text)
    }
}
```

**Cause.** `RunToCompletion` drives the tool loop until Claude gives a final response, then returns a `*BetaMessage` and an error. The content of that message is a `[]BetaContentBlockUnion`. Its text blocks narrow to `BetaTextBlock`, the Beta-namespace type, and `TextBlock` is not the type to use.

**Fix.** Keep the `AsAny()` type switch and change the case:

```go
message, err := runner.RunToCompletion(context.Background())
if err != nil {
    log.Fatal(err)
}
for _, block := range message.Content {
    switch block := block.AsAny().(type) {
    case anthropic.BetaTextBlock:
        fmt.Println(block.Text)
    }
}
```

**Related check.** The same namespace applies on the way in. The messages handed to the runner are a `[]anthropic.BetaMessageParam`, built with the Beta constructors:

```go
Messages: []anthropic.BetaMessageParam{
    anthropic.NewBetaUserMessage(anthropic.NewBetaTextBlock("What's the weather in Paris?")),
},
```

Tool handlers follow the pattern too. A handler that answers with text wraps it in Beta types:

```go
return anthropic.BetaToolResultBlockParamContentUnion{
    OfText: &anthropic.BetaTextBlockParam{Text: "Sunny, 72°F"},
}, nil
```

When code written for non-beta calls is adapted to the runner, review the input messages, the handler results and the output blocks for the `Beta` names.